Every Sunday night, Priya copies numbers from five browser tabs into a note so that she knows where her catering company stands before the week begins. The /monday-brief skill in the Claude for Small Business plugin replaces that routine. A skill is a set of instructions for Claude, and this one has it read every connected business tool and write a single page that takes about a minute to scan.

Each kind of tool contributes something specific. Accounting supplies cash and receivables, the payment processor shows the sales trend, the CRM gives the pipeline, the calendar covers the week, and email surfaces anything urgent. With the plugin installed and set up and her tools connected, Priya asks Claude for a Monday morning brief, names the tools to pull from, and gets the one-page result.